The fields of `anthropic.MessageNewParams`, the request struct for Claude API messages in the Anthropic Go SDK, include these five. `Model` takes a value such as the constant `anthropic.ModelClaudeOpus5_6`. `MaxTokens` takes a number such as `1024`. `Messages` is a `[]anthropic.MessageParam`, `System` is a `[]anthropic.TextBlockParam`, and `Tools` is a `[]anthropic.ToolUnionParam`. In the code below, `messages` and `tools` are slices built earlier.

```go
params := anthropic.MessageNewParams{
	Model:     anthropic.ModelClaudeOpus5_6,
	MaxTokens: 1024,
	System: []anthropic.TextBlockParam{
		{Text: "Be very serious at all times."},
	},
	Messages: messages,
	Tools:    tools,
}
```